**Q: Whose software am I hosting when I deploy an MCP tunnel? I assumed the proxy lives on Anthropic's servers.**

Anthropic makes the proxy, but you host it. The tunnel stack for an MCP tunnel on Claude Platform (research preview) has two components from two vendors, and both run inside your network. From Cloudflare comes cloudflared, an open-source tunnel connector that opens outbound-only connections to the tunnel edge and carries encrypted traffic from Anthropic to the proxy. From Anthropic comes the proxy, which does three things: it terminates inner TLS (the encryption from Anthropic's back end), verifies that upstream IPs are within an allowed range, and routes every request to the right upstream MCP server by hostname.